Testers at a penetration testing firm use personal laptops and ordinary one-time login codes, and the operations director wants Claude's help with exploit development. The tier for that work is Red Team Access in Anthropic's Cyber Verification Program (CVP), open only to organizations on Enterprise or the API, for up to 75 approved users. The firm must be able to attest to six controls: phishing-resistant multi-factor authentication, API keys replaced at least every seven days, company-domain accounts, organization-controlled devices, outbound network controls, and background checks. It then prepares evidence for the applicant category that describes it: in-house red team, cybersecurity or penetration testing firm, smaller testing firm, or government red team. Matching one of those categories doesn't guarantee approval.